A small team at a logistics company has standardized on Angular, and its data collection already sits in a Form.io project. The lead engineer wants to build a dispatcher-facing application around that project and wonders which Claude skill is the Angular entry point.

That role goes to formio-angular, a skill in the Form.io plugin for Claude. It is the Angular framework implementor for the Form.io skill library, and it works as a router over two branches. One branch builds or extends an Angular application around a Form.io project with `@formio/angular`. That branch fits the dispatcher application, and because it covers extending as well as building, it would also apply if the team already had an Angular application around the project and wanted to add to it.